**`claude -c` and `claude -r`**

Two shell commands bring back earlier Claude Code conversations. `claude -c` continues the most recent conversation in the current directory. `claude -r` resumes a previous conversation. Both are run from the terminal, before a session is open.

```bash
claude -c
claude -r
```

Because `-c` is tied to the current directory, the conversation it picks up is the latest one from the folder where the command is run.